Getting audio to work in a Linux application on the Zoom Video SDK depends on a PulseAudio configuration step marked as critical in the `video-sdk/linux` skill, part of the partner-built Zoom plugin in anthropics/knowledge-work-plugins. The step produces a two-line file with this content:

```
[General]
system.audio.type=default
```

The file is named `zoomus.conf` and goes in `~/.config`, giving the full path `~/.config/zoomus.conf`. During the same setup, the skill runs `mkdir -p ~/.zoom/logs` to make a directory for logs.